**Glossary: four terms for updating a Claude API conversation in place**

On Claude models with preserved thinking, changing the system prompt, the tools, or an earlier message can invalidate the thinking after it. The request then fails the *prefix check* and can get a 400 error. These terms name mechanisms for updating a conversation without that failure.

**Turn-scoped system message.** A `role: "system"` message with `clear_at: "next_user_message"`, used for a one-turn reminder. It requires the beta header `mid-conversation-system-clear-at-2026-08-21` and follows the user message that carries the `tool_result` blocks. On Claude Sonnet 5.5, don't send one after every tool result.

```json
{
  "role": "system",
  "clear_at": "next_user_message",
  "content": "Run the linter before you report that a task is done."
}
```

**Cleared reminder.** A turn-scoped message that the API has stopped showing to Claude. Clearing happens at the next user message, including one made only of `tool_result` blocks. The reminder remains in your `messages` array unless it holds something you must remove. Deleting or rewording it makes later thinking invalid.

**Deferred tool.** A tool declared with `defer_loading: true`. Claude's context and the prefix check both exclude it until a message or a tool search result refers to it. Up to that point you can add, update, or remove it without that being a change. After that point, each of those edits is a change. Switching the `defer_loading` flag on or off also counts as changing `tools`.

**`tool_addition` block.** A block in a system message's `content` array that gives Claude a tool. Its `tool` field is either a `tool_reference`, which holds the `name` of a tool you already declared, or a `tool_definition`, whose `definition` holds the `name`, `description`, and `input_schema` of a new tool. Both kinds can share one system message. The `tool_definition` kind needs the beta header `inline-tools-2026-09-15`.